**GitLab configuration disappeared. How do I confirm it was deleted?**

Filter the Claude Compliance API feed (`GET /v1/compliance/activities`) with `activity_types[]` set to `gitlab_configuration_deleted`. This activity, returned as a `GitlabConfigurationDeleted` object, records an organization admin deleting a self-managed GitLab configuration, the kind admins create for syncing plugin marketplaces. Every such event includes `gitlab_configuration_id`, so compare that against the ID of the configuration you lost. The event may also show `display_name`, `hostname` and `port`, though each of those is optional and can be null. Keep paging until `has_more` is `false` before concluding that no deletion was recorded.